# Setting up the Sentry autofix quickstart, stage by stage

The Sentry autofix quickstart in `anthropics/claude-quickstarts` has a Claude Managed Agents session fix production errors from Sentry and open pull requests. Its setup passes through these stages.

**Stage 1: launch.**

```bash
cd managed-agents/sentry-autofix
./start.sh
```

`start.sh` installs the Sentry plugin for Claude Code, or updates it, and then launches the guided setup. `.claude/settings.json` is what enables the plugin at project scope. The walkthrough that Claude follows is in `CLAUDE.md`, alongside a debugging table and extensions.

**Stage 2: apply the definitions.** `agents/setup.sh` first runs `ant apply`, the `ant` CLI command that syncs the agent, environment and vault definitions kept in `agents/issue-fixer/`.

**Stage 3: give the vault a credential.** If the vault has no Sentry credential, `agents/setup.sh` continues with `npm run sentry-login`. The code in `src/sentry-login.ts` performs MCP OAuth, covering discovery, dynamic registration and PKCE. It saves the outcome as an `mcp_oauth` vault credential and finishes with a validation probe. Webhook-started sessions need this credential because Claude Code doesn't share the plugin's OAuth session.

**Stage 4: try it on a real bug.** `demo-app/` is a deliberately available test target: a small Express checkout service, instrumented with `@sentry/node`, that returns a 500 for any cart without a coupon code.

**Stage 5: before deploying.** The README advises passing only `/webhooks/sentry` through the tunnel or proxy. `HOST` should stay on `127.0.0.1` unless auth sits in front of the remaining routes.